**A Ruby helper that installs its own gems**

Marta maintains a skill that pulls text out of saved HTML pages. Her Ruby helper needs Nokogiri, and her instructions currently open with a separate setup step that has to be finished before anything runs. She wants one file and one command.

Agent Skills let a skill bundle reusable scripts in its `scripts/` directory, and a Ruby script there can declare its gems inside the file with `bundler/inline`. Bundler has shipped with Ruby since 2.6. The script needs no separate manifest and no install step:

```ruby
require 'bundler/inline'

gemfile do
  source 'https://rubygems.org'
  gem 'nokogiri'
end

html = '<html><body><h1>Welcome</h1><p class="info">This is a test.</p></body></html>'
doc = Nokogiri::HTML(html)
puts doc.at_css('p.info').text
```

Saved as `scripts/extract.rb`, it runs with:

```bash
ruby scripts/extract.rb
```

No lockfile exists, so Marta should pin gem versions. An existing `Gemfile` or `BUNDLE_GEMFILE` env var in the working directory can interfere.